**Q: Why do Zoom Marketplace apps get rejected?**

The Marketplace Publishing & ISV Guide in the Zoom plugin, which is partner-built and lives in Anthropic's knowledge-work-plugins GitHub repository, names six common rejection reasons and pairs each with advice:

1. **Excessive scopes:** request only the OAuth permissions the app needs.
2. **Missing deauthorization handling:** the app must handle the `app_deauthorized` webhook event.
3. **Broken OAuth flow:** test it thoroughly.
4. **Poor error messages:** make them user-friendly.
5. **Privacy policy issues:** the policy must cover Zoom data usage.
6. **Non-functional features:** all advertised features must work.

The guide presents these as the common reasons for rejection.